The PostHog connector for Claude lists five feature flag tools on the Claude marketplace: `create-feature-flag`, `feature-flag-get-definition`, `feature-flag-get-all`, `update-feature-flag` and `delete-feature-flag`. Three of the names put the verb first, and the two "get" tools start with `feature-flag-`. The listing names controlling feature flags among the connector's abilities.